`google_storage_bucket_iam_member` is the only resource type to destroy when removing Anthropic's grants from a customer-owned Google Cloud bucket in Enterprise Frontier Safeguards (EFS, in beta). Once your Anthropic account team confirms that Anthropic has stopped using the bucket, run this with your last apply's values:

```bash
terraform destroy \
  -target=google_storage_bucket_iam_member.object \
  -target=google_storage_bucket_iam_member.list \
  -target=google_storage_bucket_iam_member.bucket \
  -target=google_storage_bucket_iam_member.review_object \
  -target=google_storage_bucket_iam_member.review_bucket \
  -var "project_id=acme-claude-storage" \
  -var "project_number=123456789012" \
  -var "organization_id=8a3f2c1e-5b7d-4e9a-a1c6-2f4e8d0b7c35" \
  -var "bucket_name=acme-claude-retention" \
  -var "region=us-east5"
```

Check that the plan adds nothing and changes nothing.